Two minutes is the reading time that Anthropic's financial-services morning note is built around. To fit it, the layout is fixed: date, analyst name and sector coverage at the top, then Top Call, then Overnight/Pre-Market Developments, then Key Events Today, and finally Trade Ideas if there are any. This layout is Step 2, Morning Note Format, of the morning-note skill in the anthropics/financial-services GitHub repository.